Linked billing and signing in with Claude (beta) have five areas of OAuth in common: endpoints, client authentication, token requests, lifetimes, and redirect URI rules. The general OAuth rules describe that shared ground. They are not the last word for sign-in, however. Wherever a sign-in rule says something different from the general one, a sign-in request follows the sign-in rule.